**Connector policies in the new unified Claude experience**

Connector policies are set in Organization settings on Claude Enterprise plans and include Blocked, Needs approval, and per-role restrictions. In the new unified Claude experience (Chat and Cowork unified), where agentic tasks run in an isolated cloud sandbox, Anthropic enforces these policies outside the sandbox. The enforcement applies on every connector call that is made.